A data analyst, Marcus, can't rerun his report until a fix to the pipeline merges. He keeps a GitHub tab open and refreshes it between meetings to see whether the checks passed or a reviewer responded.

Claude Tag can follow that pull request for him. Claude subscribes to a single pull request and posts in the Slack channel as it moves through CI, review, and merge. One message sets up this routine, which is Claude Tag's term for standing work:

```text
@Claude subscribe to PR #482 in acme/data-pipeline. Post here when CI finishes, a review lands, or it merges, and tag me if anything failed.
```

Marcus swaps in his own pull request number and repository. The subscription wakes on activity on that one pull request; a routine set up from Slack can't fire on other repository events, such as every new pull request.